**Deal fields in the Small Business plugin's CRM field mapping**

The CRM field mapping in `crm-of-record.md`, a shared file of Anthropic's Small Business plugin, lists the deal fields that skills read in three systems:

- HubSpot Deals: `dealname`, `dealstage`, `amount`, `closedate`. The deal's company is the associated company.
- Salesforce `Opportunity`: `Name`, `StageName`, `Amount`, `CloseDate`, `NextStep`, `IsClosed`. The company is `AccountId` → `Account.Name`.
- Zoho CRM Deals: `Deal_Name`, `Stage`, `Amount`, `Closing_Date`. The company is `Account_Name`, a lookup from which the skill reads `.name`.